**I noticed lots of "show" and "validate" names in the CREparser Deal Review tool list. Which document types come in pairs like that?**

Apart from the lease and loan abstract tools, the Claude marketplace listing for CREparser Deal Review has five such pairs. Offering memoranda use om_show and om_validate, rent rolls use rentroll_show and rentroll_validate, and T12 operating statements use t12_show and t12_validate. Estoppel certificates have estoppel_show and estoppel_validate, and CAM (common area maintenance) reconciliations have cam_show and cam_validate. The list also includes a billing_validate tool. The connector is built for reviewing commercial real estate deal documents inside Claude.